**Bridging a chat app through a Claude Code plugin**

A plugin that supplies a message channel, for example a bridge between Claude Code and Telegram, may need settings such as a bot token from each user. Claude Code can ask for that configuration at the time the plugin is enabled, provided the channel is declared in the manifest at `.claude-plugin/plugin.json`. The declaration goes in the manifest's `channels` key, which lists the message channels the plugin offers and ties each one to an MCP server of the plugin.